# Questions and answers: MCP code-mode sandboxes beyond JavaScript

Programmatic tool calling (code mode) lets a Model Context Protocol (MCP) host run model-written scripts that call tools. These answers cover hosts that want another script language. The runtimes named are examples whose maturity needs checking.

**Can the model write Python?**
Monty is an example Python sandbox for Rust hosts. It is a minimal Python interpreter built for AI use cases and performs no I/O by default. It is experimental.

**What about TypeScript?**
pctx is an early-stage option for hosts written in Python or Rust. It packages code mode concepts as a library and includes low-level Rust support.

**Is there a runtime that is not tied to one language?**
Wasmtime, usable from Rust, C or Go hosts, covers any language: compile the code to Wasm and run it with capability-based security.

**Does each runtime need a different integration?**
No. With any sandbox, the host injects function stubs, catches calls to them over an in-process or stdio channel, and dispatches them to MCP servers as `tools/call` requests. Since the channel is in-process or stdio, network permissions can stay fully denied.

**Which component does what?**
The sandbox runs the generated code in isolation, without direct network access, and reaches outward only through the stubs. The host brokers: it maps a call to the correct MCP server, executes it and returns the result to the sandbox. The model sees just what the sandbox returns, usually `console.log` output or a final return value.